Offer numbers need a human check before a candidate sees them or a document heads to signature. When preparing a job offer in Claude Cowork, you build that checkpoint into the prompt by stating that the result is a draft awaiting your approval. A few words do it: ask Claude to fill out the offer fields "for my review."